**One client library, two destinations**

A tutoring platform uses a self-hosted Claude Managed Agents server for its homework-feedback agent and the hosted service for a prototype essay coach. To get file requests working on the self-hosted server, a developer put an extra beta value into a shared HTTP helper that every request passes through. Homework uploads began to work, and the hosted prototype's requests began to be refused.

The value in question is `self-hosted-files-2026-12-09`, the beta that a self-hosted server requires for its Files API preview. It belongs only on requests to your own server, since the hosted service refuses it. The helper should therefore choose by destination: include the value in the `anthropic-beta` header for file requests to the self-hosted server, and omit it for the hosted service. Removing it everywhere is no fix, because the self-hosted server returns `400` for file requests without it.